**I ran the ip-legal patent triage on our new feature, and every piece of one independent claim lines up with what we built. I'm a bit nervous. What does it say we should do now?**

Stop and get patent counsel. That is the recommendation of the `fto-triage` skill in Anthropic's claude-for-legal ip-legal plugin when every element of an independent claim maps to the product on a literal read. The skill names the options that typically follow: a formal freedom-to-operate opinion, a design-around, a license, a validity challenge through IPR (inter partes review) or PGR (post-grant review), or, rarely, proceeding at risk. It leaves the selection to the company, describing it as a business decision informed by counsel.